An install named something other than `mcp-tunnel` needs its own name substituted in every step and command of a Claude Enterprise MCP tunnel certificate authority (CA) replacement. Other defaults hold unless a step overrides them: Helm reads `values.yaml`, Docker Compose runs from the deployment directory, and Argo CD or `kubectl apply` (including Kustomize) falls back on the Helm instructions where it has none of its own. Have the chart version and digest ready for `helm upgrade`, from your records or through a recovered digest, and work from a terminal that has access to each install and OpenSSL 3.